Evals for a tabletop campaign note-keeper behave strangely on the longest sessions. The examples pulled from traces start mid-conversation and have no system prompt, and some tool results stop short.

Those examples were shortened. In Claude OpenTelemetry tracing with Full content, the mode that records prompts and responses, each span (one step in a trace) holds up to 0.75 MB of content by default. Past that, the Anthropic SDK or the Claude API trims the content and sets `anthropic.content.truncated` to `true`. The trimming differs by span type. On request spans, the system prompt and the earliest messages go first. On tool spans, blocks are removed from the end of the result.

The developer can filter out spans with that flag when building evals. If the observability platform accepts larger payloads, raising or removing the limit keeps long content whole.